A team building a Claude-powered invoice extractor plans to tweak its prompt round after round, keeping each change that raises the score. They chose twenty test invoices because that is what their accountant can check over lunch, and they hope to catch gains of a few points.

This repeated tune-and-measure loop is called hill-climbing, and it changes how the test set, or eval, should be sized. In the `/claude-api build-eval` workflow, when a team already knows it will hill-climb, the input set is sized against the change it hopes to detect, not only against how many cases a person can review. A pass rate has a noise floor of roughly `1/sqrt(n·reps)`, for n cases each run reps times. Twenty invoices run once give about ±22 points, far wider than a gain of a few points, so the team needs more cases or more repetitions.